Having already recorded her department's habits and risk appetite once, a head of litigation at a construction firm asks which of them carry over to each new demand letter and which she will be asked again.

The demand-intake skill in the litigation-legal plugin of Anthropic's claude-for-legal repository begins by loading this file:

```
~/.claude/plugins/config/claude-for-legal/litigation-legal/CLAUDE.md
```

From it the skill takes four things. Demand-letter practice covers insurance-tender timing, the materiality threshold for matter creation and any seed-doc templates. Landscape covers counterparty type and repeat-adversary patterns. Risk calibration is used to pre-estimate materiality. House style is the fourth.

Tone, compliance period, marking and signer are not practice-level defaults. The skill sets them per matter in its "Posture for this matter" step, so she is asked about them for each demand.